In scope, "Model deprecations" on Claude Platform takes in every Claude model, legacy ones included. Claude Sonnet 5, a legacy model released June 30, 2026, can therefore be looked up there alongside models of the current lineup such as Claude Sonnet 5.6, Claude Opus 5.6 and Claude Haiku 5.5. For each of them the page provides the lifecycle status and the retirement commitment. Its address is https://platform.claude.com/docs/en/about-claude/model-deprecations.